An auction house's cataloging agent tidies up too eagerly. After discarding a truncated Claude response, it inserts a newly arrived price history into the last `user` message and deletes the earlier reply to Claude's `wait` call, reasoning that fresh data makes it stale.

On the Claude API, that deletion is a mistake. The price lookup is an async tool call, whose result arrives later. When a response is left out of `messages`, the new result goes into the `user` message sent last, either added or replacing the same call's block. The edit ends there, and every other block in the message remains unchanged.

This includes the answer to a `wait` call. It stays even next to the new result, because it says how that particular wait ended.